**Cross-language name table for Claude Managed Agents clients (Java, PHP, C#, Go)**

Field and method names in Claude Managed Agents (beta) change spelling across SDKs while their rules stay the same.

| API name | Java, PHP | C#, Go |
| --- | --- | --- |
| `model` | `model` | `Model` |
| `effort` | `effort` | `Effort` |
| `speed` | `speed` | `Speed` |
| `inference_geo` | `inferenceGeo` | `InferenceGeo` |
| `stop_details` | `stopDetails` | `StopDetails` |
| `stop_reason` | `stopReason` | `StopReason` |

The three rows under `model` are settings stored inside it, next to the model ID: the effort level, the speed (`"fast"` means fast mode, billed at premium prices) and a pin on where inference runs. Moving to a new model overwrites the entire value. Retrieve the agent first and send back whatever you want to keep. Omitting speed yields `"standard"`. A setting that the new model doesn't support draws a 400 error, and the agent is left unchanged.

The last two rows belong to the `session.status_idle` event. If either has the type `refusal`, the turn was refused. A refusal without details can pass for a normal end of turn.

Those events come from a session, which two calls start and read:

| Language | Create a session | Stream its events |
| --- | --- | --- |
| Java | `client.beta().sessions().create()` | `client.beta().sessions().events().streamStreaming()` |
| PHP | `$client->beta->sessions->create()` | `$client->beta->sessions->events->streamStream()` |
| C# | `client.Beta.Sessions.Create()` | `client.Beta.Sessions.Events.StreamStreaming()` |
| Go | `client.Beta.Sessions.New()` | `client.Beta.Sessions.Events.StreamEvents()` |
| CLI | `ant beta:sessions create` | `ant beta:sessions:events stream` |

When this pair replaces a hand-written loop, run a test session before production traffic reaches it.